**Would rather not hand-build `InvokeModel` requests in Go. Does Anthropic ship anything for Claude on Amazon Bedrock?**

It does. Anthropic's Go SDK includes a `bedrock` package for calling Claude through Amazon Bedrock, and you fetch it like this:

```bash
go get github.com/anthropics/anthropic-sdk-go/bedrock
```

Two things to plan for. If you also want to run Anthropic's example that lists available models, it needs AWS's own client, `github.com/aws/aws-sdk-go-v2/service/bedrock`. And if you call Claude models numbered 4.6 or lower on the `bedrock-runtime` endpoint, pin your SDK version: the latest Anthropic SDK sends API version `2026-10-21` by default, which those models don't support on Bedrock, and requests can return a 400 error.